**Recovering when GKE upgraded before the sandbox migration ended**

Two recovery paths exist for a GKE cluster that got to 1.37.2-gke.1325000 while self-hosted Claude Managed Agents was still short of completing its Agent Sandbox `v1beta1` migration. A cluster that serves `v1alpha1` and `v1beta1` together needs its stored-version record corrected. A cluster that serves `v1beta1` alone is handled per environment: those still installed on `v1alpha1` get their sandbox Helm chart reinstalled, and the rest only need owner references changed to `v1beta1`. To learn which case applies, read the output of `kubectl api-versions | grep agents.x-k8s.io`.